**New to Managed Agents here. What's a "thread" compared with a session, and how can I tell which thread is the main one?**

In the Claude API's beta Managed Agents sessions, a thread is an execution thread that lives inside a session. Every session has exactly one primary thread and may have any number of child threads, including none.

To tell them apart, read `parent_thread_id` on the session thread object, which the Archive Session Thread endpoint returns. For a child thread it holds the ID of the thread that spawned it. For the primary thread it is null, as in this excerpt:

```json
{
  "id": "sthr_011CZkZVWa6oJjw1rgXZpnBt",
  "parent_thread_id": null,
  "session_id": "sesn_011CZkZAtmR3yMPDzynEDxu7",
  "type": "session_thread"
}
```